**Q: I've been reading through the math-olympiad plugin and I like that it can decline to answer. At what point does it give up, though? Is it three failed fixes for every model?**

Three is right for two of the tiers, but not for Opus. The math-olympiad skill, in anthropics/claude-plugins-official, practices calibrated abstention, saying "no confident solution" rather than bluffing. Its `model_tier_defaults.md` file sets the abstain threshold by counting consecutive revise cycles that fail. For Haiku and for Sonnet, the threshold is 3 consecutive failed revise cycles. For Opus it is 5, and the file's note on that higher number is "trust the model's ability to eventually fix."